Uploading data, executing Cell Ranger analysis, tracking a pipeline's progress, retrieving results and performing quality control checks are all things a user can do with one Claude extension for single-cell analysis pipelines. That extension is 10x Genomics Cloud, whose listing in the Claude plugin marketplace names these five tasks and describes it as letting Claude interact with the 10x Genomics Cloud platform.